**Deprecated `id` field in `BetaClaudeTagDeletedSlackChannel`**

The `id` field of `BetaClaudeTagDeletedSlackChannel` holds the identifier of the Slack channel that was removed from Claude Tag, and it is deprecated. That object is the response of the Claude API's beta Remove Slack Channel endpoint, `DELETE /v1/organizations/claude_tag/slack_channels/{id}`. Use `slack_channel_id` in its place. The two fields always carry the same value.